A script that automates dependency upgrades across a furniture retailer's repositories has reached the assembly-instructions assistant. Its author must decide what the script writes for the Claude client in three cases: the release check succeeds, finds nothing, or cannot run.

For a move to 1.x of `anthropic`, the Python SDK for the Claude API, the check comes before any pin, using `pip index versions anthropic`.

When 1.x releases are published, the script uses the newest 1.x it finds. When no 1.x release exists yet, it stops and tells the user, because a 1.x requirement would then be uninstallable. When the check is impossible, for instance in a sandbox with no network, it proceeds with a range:

```text
anthropic>=1,<2
```

That fallback has not been verified against the published releases, so the script lists it in its report as an unverified pin.